Volunteers at an animal shelter wait on an empty screen while Claude drafts long adoption profiles for a tool. The developer wants the text to show as it is written, but the TypeScript project is pinned to an older SDK release.

The setting is `eager_input_streaming`, which on a streamed Claude API request sends a tool's input in fragments as it is generated. With the tool runner (beta), `betaZodTool()` and `betaTool()` take it as an option in `@anthropic-ai/sdk` 0.136.0 and later. Older versions add it by spreading the helper's result:

```ts
const tool = { ...betaZodTool({...}), eager_input_streaming: true };
```

In Python the decorator passes it through:

```python
@beta_tool(eager_input_streaming=True)
```

The API no longer validates the input in this mode. `betaZodTool` and `@beta_tool` on a function with typed parameters validate it before `run`, while `betaTool()` hands `run` whatever was parsed and needs its own check.